**Choosing credentials for a proof of concept or a wider rollout**

For a proof of concept limited to one team, Claude Desktop on a third-party provider (3P) can authenticate with a shared key: an API key, a service account key, or a bearer token. Users on such a key have no identity of their own at the provider, and organizations using the Enterprise Admin Console won't find static keys or bearer tokens there. A credential helper and a self-run authenticating proxy or gateway are also options. When each person needs a distinct identity at the provider, per-user sign-in inside the app provides it.